Seeing a prompt for `cat` on a file outside your working directories, though Claude Code is in `bypassPermissions` mode, points to one setting: `permissions.blockReadsOutsideWorkingDirectories`, available from v2.1.257. With it on, recognized file-reading Bash commands prompt for such reads, and so can an unsandboxed retry. To have some of those commands, like `cat`, obey your ordinary rules and mode on a given path, exempt that path with the `permissions.blockReadsExemptPaths` key.